**Pre-flight checklist before adding a credential to a shared Claude Tag Bundle**

When several people maintain Bundles, a new credential can collide with existing settings. Run through these checks before calling the Claude Tag API (beta; Claude Enterprise organizations only).

**Will the credential be usable?**

- [ ] Claude calls the service over HTTPS on port 443. Any method works, but both host and path prefix must match.
- [ ] The traffic is covered by domain entries. Uncovered requests get no credential even when the API accepts the host. In an Anthropic-hosted environment, GitHub requests and fetch tool requests fall in that group.

**Will the API accept the entries?**

- [ ] Each host has a dot, has no scheme or port, and is neither an IP address nor `*` alone.
- [ ] No wildcard spans unrelated owners the way `*.com` and `*.github.io` do.
- [ ] No host is out of every credential's reach, as Anthropic's own are.
- [ ] Nothing overlaps a block entry for port 443. Check all of your Bundles, including block entries that apply to only some methods or paths.
- [ ] Every path prefix begins with `/` and is longer than `/` alone.

**Will it return `409`?** These two checks apply within the Bundle, on adds and updates alike.

- [ ] No credential that the API can change has exactly the same hosts and prefixes. Reordering the lists makes no difference.
- [ ] No read-only credential, meaning one the API can read but not update or delete, covers any of the hosts. Different paths don't avoid this conflict.

**Will an accepted overlap cause surprises?**

- [ ] If another credential matches the same request, you know which is first in the order of precedence, since Claude Tag sends that one. Between credentials at the same level, you have no choice.
- [ ] No allow entry targets the same requests. In some channels, that pairing can cost the request its credential.